**Claude API, listing Plugin installation settings: oldest first, right?**

No, the order is the reverse. The beta List Plugin Installation Settings endpoint in the Claude API returns settings most recently created first, so the newest one leads the list.

```
GET /v1/organizations/plugins/{plugin_id}/installation_settings
```

The call is made for a single Plugin, identified by `{plugin_id}` in the path, and that Plugin is one owned by the organization. What comes back is that Plugin's installation settings, which say which members the Plugin is for. The ordering goes by when each setting was created.